**Own server certificate, cert checked, `.env` files corrected. Can I apply the fix to all my MCP tunnel hosts at once?**

Go one host at a time. Applying the change is the last step of deploying a corrected domain or ID for a Claude Enterprise MCP tunnel that uses your own server certificate. On Docker Compose, apply it on each host whose `.env` or token changed, in sequence. On a Kubernetes install, you apply the change in the cluster instead.

Once it is applied, test the tunnel with a tool call. A research preview tunnel in claude.ai has to be on release 3.0.0 or later for these steps to apply.